Managing TikTok comments from Claude means being able to reply to, hide or unhide them, and to delete the comments and replies that the account itself posted. These TikTok actions are offered by Windsor.ai for Social Media, a connector in the Claude marketplace, and according to its listing each one runs only after Claude has asked the user to confirm it.